A studio ships both a fitness tracker and a meal logger, each registered as its own OAuth app with Claude account login. The developer tries to join the two user tables on the login identifier, lowercased for tidiness, and no rows match.

Signing in with Claude (in beta) uses a pairwise `sub` claim in the ID token, the signed JWT identifying the person. The value is stable for one Claude account within one OAuth app. Every other app receives a different `sub` for that account, and this includes apps from the same developer, so the join can't work.

Within each app, `sub` is a steady key for the account. The studio should store it exactly as received, as an opaque, case-sensitive string of up to 255 ASCII characters, without lowercasing it or parsing meaning out of it.